**Q: Just checking before I tell my manager anything: SENDABLE on a Claude for Manufacturing supplier email means it's ready for me to send, and not that it already went out?**

That's right. The `supplier-quote-request` skill uses `SENDABLE` on a supplier email only when nothing holds the draft. The label means ready for the buyer to send, never that anything was sent. Sending is always the buyer's job.

One condition that stops a draft from being `SENDABLE` is having no contact address on file for the supplier. In that case the draft is labelled HELD, and the skill tells Claude to write a placeholder where the address belongs:

```
[recipient: not on file]
```

An invented address is never used to fill the gap.